**I'm assuming a "guided" deployment tool like Claude's Deploy on AWS plugin stops and asks me about every little setting. Is that how it goes?**

No. According to its listing in the Claude plugin marketplace, Deploy on AWS makes straightforward decisions automatically. It prompts you only when a choice is genuinely ambiguous. The word "guided" describes its five-stage workflow, which runs from codebase analysis through service recommendations, monthly cost estimates and Infrastructure as Code generation to deployment. Sizing has a default too: the plugin uses dev-sized configurations unless you specify "production-ready".